**The `workspaces` path of a Claude API service account**

`/v1/organizations/service_accounts/{service_account_id}/workspaces` is the Claude API path for the workspaces of one service account. Two beta operations use it:

```
POST /v1/organizations/service_accounts/{service_account_id}/workspaces
GET /v1/organizations/service_accounts/{service_account_id}/workspaces
```

POST is Add Workspace To Service Account, and GET is List Workspaces For Service Account. Both require an OAuth access token with the `org:admin` scope, and neither accepts an Admin API key.